**Q: Who is the ip-legal plugin meant for, and where do I go if it's not my field?**

The opening preamble of its setup interview, the cold-start-interview skill in anthropics/claude-for-legal, says that `ip-legal` is for people who manage trademarks, copyrights, patents, trade secrets and open source obligations. It names four kinds of work: clearance, enforcement, portfolio tracking and IP clauses in agreements. For anyone whose work falls outside that area, the preamble asks "Not your area?" and points to a different command:

```
/legal-builder-hub:related-skills-surfacer
```

The same short preamble ends by asking whether you want the quick or the full setup.